Wispr Flow's integration for Claude includes a capability that its marketplace listing calls "Search and recall meetings." A user asks about a past meeting, and Claude carries out three steps: it finds the meeting, reads the transcript and answers. The example question given on the listing is "What did we decide about pricing last week?"